# How to set up Claude Code on a corporate network

A company network can interfere with Claude Code at three points: the download, TLS verification, and the login callback. Work through them in order and apply only the steps whose symptoms you see.

**Step 1. Get the installer through.** An installer that hangs or fails behind a corporate network most likely cannot reach its download host, `storage.googleapis.com`. Set your proxy first, substituting your own host and port, and then run the installer again:

```bash
export HTTPS_PROXY=http://proxy.example.com:port
```

Where a proxy is not an option, ask your IT team for the offline package.

**Step 2. Trust the company certificate.** `SELF_SIGNED_CERT_IN_CHAIN` and other TLS errors appear because your company injects its own certificate. Tell Node where the corporate certificate authority (CA) bundle is:

```bash
export NODE_EXTRA_CA_CERTS=/path/to/company-ca.pem
```

Add the same line to your shell profile so that the setting persists.

**Step 3. Finish the login.** If `/login` opens a browser while the terminal stays at "Waiting for authentication…", the localhost callback is usually blocked. A strict firewall is a common reason, as are remote SSH sessions and devcontainers. Switch to the manual flow:

1. Copy the URL that the terminal printed.
2. Complete the login in any browser.
3. Paste the code you get back into the terminal.

**If the terminal install is still giving trouble.** The quickest way to get unblocked is Claude Desktop, where Claude Code has nothing to install. Sign in with a paid Claude plan and open the "Code" tab.